The Migma plugin for Claude suggests audience segments, meaning groups of subscribers to target, with AI. Instead of setting filters, the user describes who they want to reach, and Migma proposes segments from that description. Migma's listing on the Claude marketplace says that relevant emails keep subscribers around, lift engagement and help every campaign convert.